**Q: We have an internal database and a couple of third-party APIs. Is there a Claude feature for hooking it up to those, or is it limited to what's in the prompt and its training?**

Tool use is the feature you want. External system integration is one of its key benefits: it connects Claude to databases, APIs, and other services. Your application sits in the middle. It tells Claude how extra data can be obtained, and when Claude requests something, your server runs the code that pulls it from the database or API and returns it. By default, without tools, Claude cannot access external systems at all.